**Q: I assumed the Chattermill plugin in the Claude marketplace was just an MCP server and nothing more. Is that right?**

No, the MCP server is only one of two things in the package. The Chattermill plugin, which connects an AI agent to Chattermill customer feedback, includes both the Chattermill MCP server and a skill named chattermill-best-practices. For the server, you sign in with your Chattermill account. The skill comes alongside it in the same plugin and covers discovery, filters and deep links back into the Chattermill app.